Adding up quantities measured in two different units does not produce a usable sum. The Claude for Manufacturing plugin, in anthropics/claude-plugins-official, states it directly: "A total computed across two units is not a total." To keep that from happening when one skill passes data to another, the plugin's handoff contracts attach a unit of measure to each count and a currency code to each money value, and they allow no unlabeled number wherever units might differ. The rule is titled "Every quantity carries its unit."